A link author might hope to give Claude Code an absolute path plus a GitHub slug as a backup for machines where the path is missing. Claude Code deep links (`claude-cli://` URLs) do not behave that way. The slug is disregarded whenever a path is also supplied, whether or not that path exists, because the `cwd` parameter always wins over `repo`.